A one-sentence JSON request lists each key with its shape in parentheses, directly in the prompt to Claude:

```text
output in JSON format with keys: "sentiment" (positive/negative/neutral), "key_issues" (list), and "action_items" (list of dicts with "team" and "task")
```

The three keys show three shapes: a choice among set values, a list, and a list of dicts with named fields. This is a prompting technique. For JSON that must follow a schema, Anthropic says to use the Claude Platform structured outputs feature instead, unless more flexibility is needed.